**Why last week's export differs from this week's**

Two exports of Claude Academy enrollments from the Admin API can differ because of what members did in between. A record may be gone because its owner removed their Claude account or their Claude Academy data, either of which deletes the enrollment. A record may be new, even for a course begun earlier, because the member had it under a personal account and then moved it to your organization, where it now counts and appears in `GET /v1/organizations/academy/enrollments`.